**Letting the user answer back**

A support engineer called Mei has a Claude Code mod that only displays information. Now she wants colleagues to type a ticket title, make a choice and confirm, all inside the mod's pane, and she wonders which pieces accept a response and how people get from one to the next.

Three of the elements that a mod draws are controls that take input: `Button`, `Input` and `Select`. The user presses Tab to move between them and uses whichever one has the focus.

```javascript
const noop = () => {}

Box({
  flexDirection: 'column',
  children: [
    Input({ key: 'title', label: 'Title', value: '', onSubmit: noop }),
    Button({ key: 'save', label: 'Save', onPress: noop }),
  ],
})
```

In this JavaScript, `noop` stands in for her own callbacks. Opening the pane with `focus: true` requests keyboard focus for it.